Users of a genealogy site ask questions about transcribed family letters, and each answer links back to the line it rests on. The developer attached a transcriber's note to every letter and is puzzled that the note never shows up as a quoted passage.

The citations feature of the Claude API draws cited passages only from text in a document block's `source` content. The optional `title` and `context` fields do reach the model, but neither is used toward cited content. If users should be able to see the note quoted, its text has to go into `source`. In this Python SDK block, only the `data` string is citable:

```python
{
    "type": "document",
    "source": {
        "type": "text",
        "media_type": "text/plain",
        "data": "We arrived in spring. The farm is small.",
    },
    "title": "Letter from Anna",
    "context": "Transcriber's note: the ink is faded.",
    "citations": {"enabled": True},
}
```